**Three threads, but only two reported `budget_reached`. Did the third escape the cap?**

*Multiagent session on Claude Managed Agents. I count per-thread idle events and declare a budget pause when all of them match. One said `end_turn`, so my count never completed.*

Counting thread events is unreliable here. A budget pause first appears on the stream as a `session.thread_status_idle` event with `stop_reason: budget_reached` for each thread as it pauses. A thread whose final request both crossed the cap and finished its turn reports `end_turn` instead, which would explain your third thread. The session still reports `budget_reached` in that case. Detect the pause from the session-level `stop_reason`, which arrives on the `session.status_idle` event, and treat thread-level stop reasons as detail only.